**Q: Can my MCP server check once at startup whether Claude supports asking the user for input, then cache that?**

Don't cache it. On Model Context Protocol (MCP) specification version 2026-07-28, Claude states on each call which kinds of request it can take, in this field:

```
params._meta["io.modelcontextprotocol/clientCapabilities"]
```

Read it on every `tools/call`, because the value can change from one call to the next. If a call declares no `elicitation` (the capability for form and link requests to the person), don't send one. Return an ordinary result that says what's missing. The declaration only tells you when not to ask. Even when `elicitation` is present, it doesn't promise that a person will see the request.